**A readable label for each Skill in Terraform**

For a label that people can read, the Anthropic Terraform provider (public beta) gives every Skill a single line of text of up to 255 characters. A Skill created without one still has it, because the value is then taken from the frontmatter `name` in its SKILL.md file. Uniqueness is not guaranteed, so the label cannot tell Skills apart reliably; the unique identifier is `id`. The label's attribute is `display_name`, found in the `items` of the `anthropic_skills` data source.

```hcl
data "anthropic_skills" "custom" {
  source = "custom"
}

output "custom_skill_names" {
  value = data.anthropic_skills.custom.items[*].display_name
}
```